The Accessfy Accessibility Checker – WCAG 2.2 plugin in the Claude marketplace bundles several parts. One is the component named Accessfy, which runs on the user's computer. Alongside it come `accessfy-audit` and `accessfy-auditor`, and five slash commands: `/audit`, `/doc`, `/fix`, `/report` and `/sr`. The last item in the listing is `PostToolUse`, described as running after a tool call.